After adding web search to a travel research assistant that already let Claude run code, a Go developer meets results of a different type, some with nothing to print. When another tool in a Claude API request lists code execution in its `AllowedCallers` (as `web_search_20260209` and later do by default), output can arrive as an `anthropic.CodeExecutionToolResultBlock`. Handle it in the Go SDK by switching on `b.Content.Type`. The type `"code_execution_result"` has readable `Stdout` and `ReturnCode`. The type `"encrypted_code_execution_result"` has no readable stdout but still supplies `ReturnCode` and `Stderr`. Every other type is an error, reported in `b.Content.ErrorCode`.

```go
// inside: switch b := block.AsAny().(type)
case anthropic.CodeExecutionToolResultBlock:
    switch b.Content.Type {
    case "code_execution_result":
        fmt.Println("stdout:", b.Content.Stdout, "exit:", b.Content.ReturnCode)
    case "encrypted_code_execution_result":
        fmt.Println("encrypted output, exit:", b.Content.ReturnCode, "stderr:", b.Content.Stderr)
    default:
        fmt.Println("error:", b.Content.ErrorCode)
    }
```